**Security posture** is an item under **Organization settings** in claude.ai, reachable at https://claude.ai/admin-settings/security-center. Selecting it opens a page whose heading reads **Security Center**. The settings item and the heading carry different names, but they refer to one page, the Security posture page, where members with a suitable role can view the page and attest.